**Which skill accesses count as a download in the Claude Compliance API**

Opening a skill to view it in the app leaves no download record, and neither does a background sync to the Claude apps or a service reading the skill for a member. A record is created only when the member deliberately brings skill files onto their device: using Download in Claude, saving one file from the skill viewer, or requesting an install from a Claude app. `GET /v1/compliance/activities` returns those events as `claude_skill_downloaded` activities (`ClaudeSkillDownloaded` objects).